Two old services at a bicycle-parts retailer call the Claude API, and both carry reasoning settings nobody has touched since launch. Pointed at a current model, the fit-checker fails immediately. The returns assistant runs fine, so the team marks it as finished.

The quiet service deserves more suspicion. In a measured migration, a legacy thinking configuration in a dated budget-tokens shape was rejected outright at the field level on every current Claude model, as probes verified. It had to be re-authored before any comparison could run. The period-correct form of that configuration, which does run everywhere, inflates cost instead of crashing. That outcome is worse, because nothing forces anyone to notice it.

The team should check the request parameters of both services against the current Claude API surface and re-author legacy thinking settings before keeping any cost or quality measurement.